Conditional power under 20% is the mark for stopping a trial for futility. A trial may also stop for efficacy, once results cross a boundary specified in advance, or for safety, when serious adverse events, particular Grade 4 toxicities or deaths pass set limits. No fixed numbers are given for the safety limits, which each protocol supplies itself. These three stopping rules apply to device and drug studies alike in Section 10.6, "Safety Oversight," of Anthropic's clinical-trial-protocol skill (anthropics/healthcare on GitHub).